A wildcard that opens `www.example.com` and `api.example.com` can still leave `example.com` closed, which surprises developers configuring deny-by-default (`limited`) networking in Claude Managed Agents. The pattern `*.example.com` covers subdomains only. The reverse also holds: writing just `example.com` admits that exact host and none of its subdomains. A job that needs the whole family writes one entry of each kind in the environment's `allowed_hosts` list:

```json
{ "networking": { "type": "limited", "allowed_hosts": ["*.example.com", "example.com"] } }
```